**Q: Any reports on how Claude Opus 5.5 does in GitHub Copilot CLI or VS Code?**

A testimonial on Anthropic's Claude Platform page covers both. It reports that in testing across GitHub Copilot CLI and VS Code, Claude Opus 5.5 "used among the fewest tokens and steps we measured." For VS Code specifically, it makes a comparison with the earlier model: Claude Opus 5.5 solved more terminal tasks than Opus 5, and did so in less than half the steps. These results come from the quoted tester's own measurements. The same testimonial adds that beyond making individual tasks more efficient, the model is "making developers' bigger projects more achievable."